Educators at a public aquarium draft school-visit lesson plans with Claude Enterprise. Each autumn they paste their best conversations into a shared folder by hand, and a developer wants to collect that material automatically.

An Enterprise Admin API key with the Compliance API scope `read:compliance_user_data` covers the job, provided the Compliance API is on. A scope is a permission that the key holds, and this one reads members' chats, files, projects, artifacts, and session transcripts. It also reads organization users, group members, and, in beta, user preferences. The user and group records are useful if the collector should follow the education team's membership.

Either the primary owner or an organization owner can select this scope, though an organization owner can do so only on a key for their own organization. The scope reads and never deletes; deletion needs `delete:compliance_user_data`.